**Q: Reading the ACME Tickets code in anthropics/commerce-agents, it looks like the cart is really just the tickets currently on hold. Have I understood that?**

You have. `MockTicketing`, in `api/mock_ticketing.py`, is the entertainment example's `StorefrontBackend`, the backend behind the buyer-facing storefront, and it treats the session's live holds as the cart. Holds come from the shared ticketing engine and expire after `HOLD_TTL_S`. Two other details of `MockTicketing` are specific to ticketing. Its `get_disclosure` method itemizes the fees, which is what a buyer needs when asking what a price is made of. Resale rows, the listings for resold tickets, each carry a value score.